**Logging from middleware in Anthropic's TypeScript client**

To log from inside middleware on the Anthropic TypeScript SDK client, a developer can use the logger that was added on 2026-06-09. It is named `ctx.logger` and arrived with version 0.103.0. A project on 0.101.0 or 0.102.0 can already use middleware, because client support for it landed on 2026-06-05 in 0.101.0, but those two versions predate the logger.